**Q: With tool result clearing on in the Claude API, Claude keeps losing output from `web_search` that it needs later. Can I protect just that tool?**

You can. The tool result clearing strategy of context editing (beta header `context-management-2025-06-27`) has an `exclude_tools` option that takes a list of tool names. Results from a listed tool are never cleared. As the value of `context_management` in Python:

```python
context_management = {
    "edits": [
        {
            "type": "clear_tool_uses_20250919",
            "exclude_tools": ["web_search"],
        }
    ]
}
```

Spelling varies by SDK language: Java and PHP use `excludeTools`, while C# and Go use `ExcludeTools`.

The protection has a cost. Because the excluded tool's results stay in the conversation, they go on occupying space in the context.